**Shared access for a whole Slack channel**

Two members of the same Slack channel can ask Claude for material from a service and get the same reach, because Claude signs in through an account an admin created for it there, not through either member's login. The limit is what that admin-configured account can see. This shared access comes from Claude Tag connectors, and they continue to operate in a channel even when members also use their personal connectors from claude.ai.